Opening the settings file her deputy produced, a general counsel finds several unfilled fields. Did the deputy choose to leave them blank, or were those questions simply never asked?

If the file came from the litigation-legal plugin's `cold-start-interview` skill (GitHub repository anthropics/claude-for-legal), the skill's rule is that blanks should be choices. It tells Claude never to write a practice profile, the configuration produced by the setup interview, with silent gaps. Every `[PLACEHOLDER]` marker should stand for a deliberate decision by the user to skip, not a question that scrolled past. The skill also restricts the `LIMITED DATA` footer: it is for thinness in seed documents only, meaning the exemplars such as memos, templates or briefs that the user shares. It is not to be used for questions that the interview never actually asked.